**Can I tell an MCP server why I'm aborting a request, or is cancellation just an ID?**

You can include an explanation. `CancelledNotificationParams`, the params object of the `notifications/cancelled` notification in the Model Context Protocol (MCP) spec 2026-07-28, has an optional string field named `reason` that describes why the request was cancelled. For a cancellation that the user asked for, the params look like this:

```json
{
  "requestId": "123",
  "reason": "User requested cancellation"
}
```

The spec says the reason MAY be logged or presented to the user. That is permitted behavior and not a guarantee, so write the text in a form a person could read, and don't count on it being displayed. Only `requestId` is required.